An accessibility-audit tool for websites lets customers pick a fast, balanced or premium plan, each backed by a different Claude model. Its developer wants to switch on one "ask for guidance" reminder everywhere.

That reminder is the mid-conversation nudge for the advisor tool (beta, header `advisor-tool-2026-03-01`), which lets an executor model consult a higher-intelligence advisor model while it works. The nudge is an extra user message telling the executor it has not called the advisor yet. Anthropic's testing found that the payoff depends on which model is the executor:

- On Claude Haiku 4.5, task pass rates climbed by roughly 7 percentage points.
- On Sonnet, there was no measurable change.
- On Opus, pass rates dipped slightly.

So the developer enables the nudge for the Haiku plan and leaves it off for Opus. Nudging the Sonnet plan requires care over timing: measure when it first calls the advisor, and nudge later than that.